Whether a project calls for a Zoom meeting or a custom video session is the question to settle at the very start of a Zoom meeting build. When the user's need turns out to be actual Zoom meetings, the Meeting SDK is the route, and the references for the relevant platform are brought in after that. Claude is given this sequence by the Zoom plugin's `/build-zoom-meeting-app` skill, a slash workflow in anthropics/knowledge-work-plugins for building or embedding a Zoom meeting flow.